**The seven values of `--format`**

`--format` takes one of seven values in `ant`, the CLI for the Claude API: `auto`, `json`, `jsonl`, `yaml`, `pretty`, `raw` or `explore`.

```bash
ant models retrieve --model-id claude-opus-5-6 --format yaml
```

Two of them, `auto` and `json`, produce indented JSON. The name `pretty` can mislead: it surrounds the response with a drawn box intended for human readers, and what it prints is not JSON.